The Litigation Counsel Plugin, named `litigation-legal`, is part of Anthropic's GitHub repository anthropics/claude-for-legal. It supports in-house litigation counsel who manage a portfolio of matters. A cold-start, the setup interview on first run, captures the user's risk calibration, dispute landscape and house style, and these form the frame that every matter is triaged against. Uniform intake then turns each new matter into a structured log entry and a per-matter history file. Status rollups and deep-dive briefings read from that log.